An independent economist writes long threads, short posts and newsletter-style pieces, and he is tired of juggling a different app for each step and each network. He wants to know whether one tool covers writing, timing and publishing, and who else relies on it.

Typefully's listing on Claude's marketplace speaks to both questions. In its own words, Typefully is "the social media scheduler top creators and brands use to write, schedule, and publish tweets, threads, and posts." The statement about top creators and brands is the listing's own claim. The platforms it names are X (Twitter), LinkedIn, Substack, Threads, Bluesky, and Mastodon. For the economist, that means the three stages he cares about, writing, scheduling and publishing, are all described as part of the same tool across those six networks.